**From time buckets to ranked rows**

A parser that loops over oldest-first time buckets, expects empty ones, and reads a `results` list inside each was written for Claude's legacy Usage and Cost API. After migration it receives rows sorted by `order_by`, every one with its own `starting_at` and `ending_at`, with dimensions under `group` and metrics under `usage` or `cost`. Idle combinations are absent. Paging changes too: `limit` now means rows rather than buckets (20 by default, 1 to 1,000 allowed), so page count depends on how many combinations have data. This row format belongs to the beta Usage and Cost Analytics API.